A district technology coordinator is checking which lookups run behind a reading or writing lesson that Claude drafts for teachers. She finds a short list. For English Language Arts lessons, Anthropic's `k12-lesson-plan-creation` skill names two available tools from the Learning Commons Knowledge Graph, the connector that gives Claude access to academic standards: `find_standard_statement` and `find_learning_components_from_standard`. The first finds the standard itself, by code or by keywords, and returns its wording, its `code` and a `caseIdentifierUUID`. The second takes that identifier and returns the sub-skills beneath the standard. The skill tells Claude to call them in that order before drafting, whenever the Knowledge Graph is connected. The Mathematics sequence in the same skill lists seven tools, so the English Language Arts list is much smaller.